Wen's platform has recorded several formal statements on a customer's record in the Claude API, and he needs to retract one while keeping the rest.

These are policy attestations on a user profile, the record of an entity a platform serves. In the beta Update User Profile endpoint, `POST /v1/user_profiles/{user_profile_id}`, `policy_attestations` is merged into the stored set, keyed by attestation key. Each value says how the platform established the attestation and replaces the stored value whole. Keys not sent stay unchanged, and a key sent with `null` is withdrawn:

```json
{"policy_attestations": {"efs_edc_20261119": null}}
```

The request needs the `platform-efs-attestation-2026-11-05` beta header, and only platforms that Anthropic has approved for this can send the parameter. Keys must be attestation keys that Anthropic has published; any other key is rejected.